**Order of Events in a `/pre-meeting` Data Pull**

This timeline traces how the `/pre-meeting` skill of Anthropic's Claude for Financial Advisors plugin sequences its data gathering.

**Stage 1: the parallel dispatch.** The data sources listed ahead of portfolio analytics go out in one message as read-only `source-extract` subagents. The email pull looks for open client requests or questions, commitments the advisor made, life events, and any tone suggesting concern or dissatisfaction. The dispatch for the planning platform (for example MoneyGuide) says, in place of a review window, that the plan is read as it stands right now. A blank is not allowed there, and neither is the review timeframe, which would suggest a lookback that doesn't exist.

**Stage 2: Claude takes over.** Once the pull is back, Claude itself runs portfolio analytics and risk (for example on BlackRock Advisor Center). This work needs the returned holdings, may involve questions to the advisor and may save a portfolio. A read-only subagent given the job returns `PARTIAL` with the analytics silently missing.

**Stage 3: the tool check.** Claude looks for the analytics platform's tools even when the advisor has said nothing is connected. If the tools are present, the analytics are part of the prep and are not presented as an offer. If the platform isn't connected, analytics are left out with no "pending" marker or gap line.

**Stage 4: settling on a portfolio.** With exactly one current saved match, Claude says which it is using and asks nothing. With several plausible candidates, or one older than the review period, it asks once whether to analyze one, save today's holdings or skip the analytics. With nothing saved, it builds a portfolio after the advisor agrees to the save.